A Client ID Metadata Document, as defined for the Model Context Protocol (MCP) in SEP-991 (created 2025-07-07), is a JSON file describing an OAuth client, and its URL doubles as the client's `client_id`. The client MUST host the document at an HTTPS URL that follows the RFC requirements. That URL MUST use the "https" scheme and MUST contain a path component, as `https://app.example.com/oauth/client-metadata.json` does. SEP-991 is Final and kept as a historical record, with the current MCP specification as the authority.